The combined message is the normal way to send a late result and new user text with async tools on the Claude Messages API. When both are ready after Claude ended its turn, they share one `user` message, and the `tool_result` block for the earlier slow call comes before the text. Claude Haiku 5.5 is the exception. That model disregards a late result more often when the user's text is in the same message, so send the result in a request of its own, and send the text after Claude's response.